**`BetaFallbackState` index by SDK**

`BetaFallbackState`, used by the Claude SDKs' client-side refusal fallback middleware (beta), is kept in memory. Its index is the position of the fallback entry that took over. To keep the state across processes, store the index and set it on a new state.

| SDK | Index |
| --- | --- |
| Python, TypeScript, PHP, Ruby | `index` |
| C# | `Index` |
| Go | `Index()` and `SetIndex()` |
| Java | `index()` |